A hobbyist programmer, Wen, contributes to community projects in her spare time and is curious about licensing. She wonders whether Anthropic's software might contain freely licensed code written by others, and if so, how those licenses fit alongside the agreement she accepted as a consumer.

The Consumer Terms of Service cover both questions. In the update effective April 15, 2024, Anthropic clarified that its software may include open source software. The same update described how open source license terms interact with the Consumer Terms of Service.

Anthropic's summary of the update notes that this description exists but leaves the details to the terms themselves. Wen should read the Consumer Terms of Service in full to see how the open source license terms and Anthropic's consumer terms work together.